**Using the Frontend Design plugin**

Anthropic's Frontend Design plugin, from the `claude-plugins-official` GitHub repository, is used by asking Claude for an interface in ordinary language. The "Usage" part of its README gives three example prompts:

```
"Create a dashboard for a music streaming app"
"Build a landing page for an AI security startup"
"Design a settings panel with dark mode"
```

Each example is a one-sentence request that names the kind of interface wanted, and together they cover a dashboard, a landing page and a settings panel.